Anthropic's deal-sourcing skill, part of the private-equity plugin in the anthropics/financial-services repository, tells Claude to use web search to find companies that match the user's criteria. It names four kinds of material to look at while hunting for private equity targets: industry reports, conference attendee lists, trade publications, and competitor landscapes. This research belongs to Step 1 of the skill's pipeline, Discover Companies.